**Old SSH encryption methods in Claude Desktop**

An old encryption method, on either the SSH server or your key, is fixed in three steps: identify the method, change it, then quit and reopen Claude Desktop. The method is named under **View details** for an error and under **Details** for a warning. Desktop signals the problem with a warning that Claude may stop connecting to a host, or with one of these messages:

* `DSA keys not supported`, or `Add a newer SSH key on <host>`
* `Incompatible SSH server`, or `Ask <host>’s admin to update its SSH server`